A platform engineer pastes prompt 03 of the Claude Code Migration Kit, and the run stops because a file is missing. The stop is deliberate. The kit bans expensive operations by configuration, and the human installs those denies by copying `templates/settings.json` to the target repo's `.claude/settings.json`, as `templates/settings.README.md` explains.

The copy has to happen before prompt 03, because the pilot run in Step 2 (stress-testing the rules) needs the denies live. The file stays active through Step 4, the compile step run by prompt 05, and the test denies are re-activated for the fix loops of Step 6, matching behavior. Prompts 03 and 04 verify that the file exists and stop without it. The kit's README reports that in one early test run this step was silently skipped and nothing caught it.